**Q: If I forget to include our company logo, I assume Anthropic's pitch-deck skill just has Claude leave the spot empty without saying anything?**

No, the missing logo is supposed to be raised with you. The pitch-deck skill in the anthropics/financial-services repository, which fills investment banking PowerPoint templates from source data, instructs Claude to use the logo file provided in the task materials. When there is no such file, the instruction is to flag it to the user with this exact text:

```
[LOGO NOT PROVIDED - please supply company logo]
```

The skill's Common Failures table lists "Missing logo" with the same remedy: use the logo from the task files, and flag it to the user if it was not provided.